The only copy of a booking-service token vanished with a reformatted laptop at an escape room chain. The token had been registered for Claude's use in Slack, so the developer hopes to read it back from there.

It can't be recovered that way. A Claude Tag Bundle credential's secret appears in no response of the Claude Tag API (beta, Claude Enterprise organizations only), not even the one returned at creation. A new `bearer` credential, the type for header tokens, includes these fields:

```json
{
  "type": "bundle_credential",
  "bundle_id": "capp_011CZkZjLP1cWxj5EtMmdgbq",
  "auth": {
    "type": "bearer",
    "headers": [{ "name": "Authorization" }]
  },
  "read_only": false,
  "last_used_at": null,
  "created_at": "2026-12-10T09:30:12Z",
  "updated_at": "2026-12-10T09:30:12Z"
}
```

The header's name is listed and its value is left out. The object helps with identifying the Bundle, the timestamps and whether the API may change the credential, but the developer has to keep the secret itself somewhere else.